**Members lost a plugin, or a version cannot be served**

When members lose a plugin, or you cannot serve a version through the Plugins API, look at whether that version's files got a scan result other than `pass` or `warn`. Such a result means the content scan is withholding the version. A scan that stays in `processing` past a deadline you chose, such as 15 minutes, calls for the same troubleshooting. Should a later read of `content_scan` return something different, follow the newer result and drop the earlier one.